An audiobook publisher annotates manuscripts with pronunciation and pacing notes on Claude Fable 5.1. The job uses 200 million input tokens and 20 million output tokens a month, and the production manager wants the bill lowered without leaving this tier of model.

Prices are quoted per MTok, one million tokens. Claude Fable 5.1, Claude Mythos 5.1, Claude Fable 5 and Claude Mythos 5 charge $10 input and $50 output, so the month costs $3,000. Claude Fable 5.2 (`claude-fable-5-2`) and Claude Mythos 5.2, which only verified organizations can use, charge $8 / $40, which brings it to $2,400.

Batch pricing goes lower. It is $4 / $20 on Claude Fable 5.2, or $1,200 for this volume, and $5 / $25 on Claude Fable 5.1, or $1,500. The move to Claude Fable 5.2 has four breaking changes to review first.